The accelerated ESMFold2 build, when run in `fast` mode, has been seen to stop with a CUDA error part-way through a long list of inputs, the Binder Gauntlet guide (anthropics/life-sciences) reports. The messages are "illegal memory access" or "unspecified launch failure", and the cause is not documented. The failure is loud: the process exits, and any input it had not finished has no output. Lost inputs should be re-run. To avoid the problem, fold fewer inputs per process, or set the following, which is slower:

```bash
EF2_GRAPH_CAPTURE=0
```